**Where to see the Claude Agent SDK V2 Session API in working examples**

A TypeScript developer who wants runnable examples of session-based, multi-turn code with the Claude Agent SDK can find them in the anthropics/claude-agent-sdk-demos repository. The one devoted to the V2 Session API is named hello-world-v2. Code that uses this API is recognizable by its function names, which begin with `unstable_v2_`, as in this line:

```typescript
await using session = unstable_v2_createSession({ model: 'sonnet' });
```